Even after splitting spend by model and service tier, the derived rate at a freight-customs paperwork tool fails to match any single price the engineer expects. He suspects that differently priced traffic is being averaged together inside each row.

The Usage and Cost Analytics API offers three further grouping dimensions for this case: `context_window`, `speed` and `inference_geo`. When computing per-token rates by dividing `GET /v1/organizations/analytics/cost` amounts (cents) by `GET /v1/organizations/analytics/usage` token counts, he adds each of them wherever prices differ by it. The addition goes on both reads so that the rows still line up:

```
group_by[]=model
group_by[]=service_tier
group_by[]=context_window
group_by[]=speed
group_by[]=inference_geo
```

The `/cost` read keeps its extra `group_by[]=token_type`. Dimensions that do not change prices for his traffic can stay out.